Keeping young users engaged depended on how quickly Solvely's real-time interactive visualizations could be generated, and Anthropic's case study describes the drop from minutes to seconds as critical for that reason. The education company had created the feature with the help of Claude's coding abilities. The model whose improved performance brought generation time down to seconds was Claude Sonnet 3.7.